# Questions and answers on the 8D in Claude for Manufacturing

*What are the eight disciplines?*
The root-cause-capa skill in Anthropic's Claude for Manufacturing plugin works with the following set: D1 Team, D2 Problem description, D3 Interim containment, D4 Root cause, D5 Chosen corrective actions, D6 Implement and verify, D7 Prevent recurrence, and D8 Close and recognize.

*Which disciplines come from the NCR?*
The first three are drafted from the nonconformance report (NCR). For D2, it supplies the quantified account of what happened, where, when, how many, and against which requirement. For D3, it supplies the containment plan, arranged by location and showing the steps already taken.

*Does Claude decide who is on the team?*
No. D1 is only a proposal, built from names on the NCR, such as the person who found the problem and the person who owns quality. The owner edits it.

*What qualifies as a corrective action in D5?*
The skill expresses a root cause as a causal chain of linked steps. A D5 action has to address D4 specifically and state which link of that chain it breaks.

*What happens to a useful action that breaks no link?*
It is classed as an improvement. The skill's reference says such an action is worth doing but belongs somewhere else, and that blending improvements with corrective actions is how a CAPA (corrective and preventive action) "closes without fixing anything."

*Would a drafted D6 make the report more complete?*
The reference warns against it. Text drafted into D6 turns the 8D into a false record of verification, and in an audit that is much worse than an 8D that is incomplete.